**Q: Is `/fact-check` in the claude-agent-sdk-demos research agent basically just "search the web and say true or false"?**

No, it prescribes more than that. The `/fact-check` slash command in Anthropic's anthropics/claude-agent-sdk-demos repository lays out a verification process with five numbered steps:

1. Claim decomposition
2. Source search
3. Verification assessment
4. Context analysis
5. Source quality evaluation

Searching is only the second step. Before it, Claude is told to break the claim into verifiable components. After it, the command has Claude assign each component a verdict, ask whether context or caveats are missing, and rate the quality of the sources themselves. The verdicts also go beyond true and false, since PARTIALLY TRUE, UNVERIFIABLE and MISLEADING are options too.